**Q: What happens in Claude Code if a mod my company requires stops running partway through a session?**

The built-in copy of the `sec-default` mod handles that case with its first four hooks: `state.set`, `turn.step`, `tool.run` and `!ui.resolve`. They read as absent until the engine has a use for them. While the engine reports that a mod the organization requires has stopped running, these hooks refuse new work with one message. The refusal lasts until that mod runs again or is no longer required. On a person's own machine, the built-in copy hears no such report.